**One review, plan, and apply workflow for Claude Platform changes**

A team that already reviews, plans, and applies its infrastructure changes can put Claude Platform changes through those three steps too. The Claude resources are written as code, so they need no separate change process. Anthropic's Claude changelog described this workflow on Dec 3, 2026, as a property of the Anthropic Terraform provider, which was released in beta on that date.